Guests of a hotel messaging assistant can only ask questions until they confirm their room number; after that, Claude should be able to order room service. The obvious implementation appends a definition to the `tools` array on the next Claude API request.

On a model that runs the prefix check, that edit is risky: a request that changes `tools` or the system prompt partway through a conversation can get a 400 error. A tool definition change also invalidates the prompt cache, and because tools come first in the cached prefix, the system prompt and messages behind them are invalidated too.

Claude Platform's add, remove, or turn off tools feature covers this case. It lets the developer add the room-service tool in a message, so the `tools` parameter stays as originally sent. The feature is in beta, and the developer should confirm that their platform supports sending such changes in `messages`.